**Runbook: the Anthropic reference pages did not load**

*Trigger.* A Claude API cost audit begins by fetching two pages. Pricing gives per-model rates and multipliers. Cost Optimization gives the current measured expectations for cost levers and the recommendation for a starting model. This runbook applies when either fetch fails.

*First action.* State the failure in the report, next to the record of which pages were fetched and when.

*If Pricing failed and Usage and Cost Analytics API reports are available:*
- Derive effective realized rates. Divide the cent amounts from `GET /v1/organizations/analytics/cost` by the matching counts from `GET /v1/organizations/analytics/usage` over the same range, leaving out `priority` rows.
- Check the plan type. A seat-based Claude Enterprise plan sees only usage credits on both endpoints. If that prevents a derivation, ask the user for the rates.
- Check each model for long context pricing, where prices depend on how long the prompt is. Such a model's derived rate stays out of use until it has been compared with the Pricing page.

*If Pricing failed and no reports exist:* ask the user for current rates. Individual accounts fall into this case, since they have no credential for the analytics API.

*If Cost Optimization failed:* the current measured figures and the starting-model recommendation are both missing. Size each lever in relative buckets and write no figures.

*If none of these routes is open and a number is still wanted:* give it with the label "unverified - from memory" everywhere it appears.